# Worked example: finding plugin skills with Terraform

A platform engineer wants the identifiers of every skill that was resolved from an installed plugin. The tool is the `anthropic_skills` data source in the Anthropic Terraform provider, which is public-beta software.

Each entry in the data source's `items` list has a nested `source` object whose read-only `type` string names the Skill's origin, and `"plugin"` is the value the engineer is after. The other three values mark skills to leave out: `"custom"` for those the platform user authored, which are private to that user's workspace; `"anthropic"` for shared, read-only Skills that Anthropic publishes; and `"anthropic_example"` for Anthropic's published samples.

A partial list could miss matches, so the engineer wants everything fetched. The optional `max_items` Number sets a ceiling on how many items come back, and either omitting it or setting it to 0 fetches them all. The engineer writes 0 to make the choice visible:

```hcl
data "anthropic_skills" "everything" {
  max_items = 0
}

output "plugin_skill_ids" {
  value = [
    for s in data.anthropic_skills.everything.items : s.id
    if s.source.type == "plugin"
  ]
}
```

The output collects `id`, the String that uniquely identifies each skill. The engineer passes these values along whole and does not parse them, because ID format and length may change over time. Had `max_items` been set to 10, the `for` expression would have examined no more than ten skills.